**Q: The `anthropic` Python package is built on `httpx`, right? I'm about to move to 1.x and our tests mock HTTP.**

That was true for 0.x. As of 1.x, the `anthropic` Python SDK runs its HTTP layer on `httpx2`, the maintained fork of `httpx`.

Your tests are a place where this matters. Mocking tools and tracing instrumentation that patch `httpx` silently stop seeing the SDK's traffic after the upgrade. Search for `respx`, `pytest_httpx`, `vcr`, `MockTransport`, `HTTPXClientInstrumentor` and Sentry's `HttpxIntegration`. Also review modules containing `import httpx` or `from httpx`, since they may be handing `httpx` objects to the SDK.